The Claude Haiku 5.5 prompting guide, which Anthropic titles "Prompting Claude Haiku 5.5," takes Claude Haiku 4.5 as its starting point and lists what changes for prompt writers. For chatbots, it covers system prompt adherence. For agents, it covers early stopping in long agent prompts. Its remaining topics are mid-turn user messages, verification on coding tasks, JSON output with your own tools, search, effort levels and safeguard refusals. Anthropic advises reading this model-specific guide first and the general prompting techniques afterward.